An analyst at a furniture importer pastes supplier page addresses into an internal chat tool and asks Claude to read them. The colleague who maintains the tool wants a green or red marker beside each address, depending on whether the page came back.

With the web fetch tool in the beta Claude Messages API, the outcome of a retrieval arrives as a `web_fetch_tool_result` content block. The block carries a `tool_use_id`, an optional `caller` and a `content` field. On success, `content` is a `web_fetch_result` block. On failure, it is a `web_fetch_tool_result_error` block with an `error_code`. Both are objects, so the marker depends on the inner `type`. In Python, on the parsed JSON response:

```python
for block in response["content"]:
    if block["type"] == "web_fetch_tool_result":
        inner = block["content"]
        if inner["type"] == "web_fetch_result":
            print("green", inner["url"])
        else:
            print("red", inner["error_code"])
```